Last quarter, a developer of a contract-drafting tool compared every thinking-depth setting on Claude Fable 5 and saved the results in a spreadsheet. The winner is written into the config. Upgrading to Claude Fable 5.1, he plans to change the model and carry the setting over.

The setting in question is effort, the primary control for balancing intelligence, latency and cost on Claude Fable 5.1. His spreadsheet doesn't transfer, because effort level names don't correspond to the same amount of thinking across models. A level called `medium` on Claude Fable 5 isn't a guarantee of equal thinking at `medium` on Claude Fable 5.1.

He should repeat the sweep on the new model. That means beginning at the default, `high`, then testing `low`, `medium`, `xhigh` and `max` against the same drafting evals, and choosing the level from the fresh Claude Fable 5.1 results.